**Q: A colleague told me Linear is the issue tracker bundled with the Customer Support plugin from Anthropic's knowledge-work-plugins repository. True?**

Your colleague has it slightly wrong. In the project tracker category, the server that the Customer Support plugin includes is Atlassian (Jira/Confluence). Linear is on the list, but as one of two other options, the second being Asana. The plugin's files don't tie their workflows to one tracker. They use the placeholder `~~project tracker`, which stands for whatever tool the user connects in that category. According to the plugin's `CONNECTORS.md`, `.mcp.json` pre-configures specific MCP servers while any MCP server in the category works, so a Linear or Asana MCP server can fill that role.